The vendor-agreement-review skill, found in the commercial-legal plugin of Anthropic's claude-for-legal repository, says a team's practice profile (the file holding its playbook) should record four liability-cap positions. They are the direct cap, expressed as a multiple of fees; indirect damages, marked excluded, capped or uncapped; the carveout list, covering what is acceptable above the cap; and the cap base, meaning which definition the team will accept. Where the playbook has just one "standard position" field, Claude is told to suggest splitting it into those four parts for more precise review.